**`state` and the PKCE code verifier**

A `state` value and a PKCE code verifier are the first things that your back end creates when a customer clicks the link button in Linked billing, a beta feature of Claude Platform OAuth. The code verifier is a random secret that proves your back end started this approval. Store both values on your back end, tied to the browser session and the customer's record. The pushed authorization request to `auth.claude.com` follows, carrying the `state` and a code challenge made from the verifier.